**We already run Claude's computer use tool. Isn't browser use just the same thing cropped to a browser window?**

No, browser use adds a second way of working with the page. The computer use tool operates through screenshots and coordinates alone. The browser use tool (`browser_toolset_20260801`) also supports screenshots and viewport coordinates, and in addition it lets Claude work with the page's structure: the accessibility tree, elements, forms, and tabs.

The two tools also differ in scope. Browser use covers webpages inside a browser that your application runs. Keep computer use for any task that needs a whole desktop, since that is the case it's meant for.